Two teammates on a hotel review-digest tool run the same `ant` command and see different resources. Each is guessing by printing environment variables and searching their home directory for config files.

Claude Platform's `ant` CLI answers this with `ant auth status`, which is meant for diagnosing why a workload picked the wrong credential or workspace. It prints the credential source the CLI selected (API key environment variable, OAuth sign-in, federation, Google Cloud, or profile), the active profile, the workspace the active token is scoped to, and the configuration directory paths:

```text
Active profile:  default
Config dir:      ~/.config/anthropic
Profile config:  ~/.config/anthropic/configs/default.json
Credentials:     ~/.config/anthropic/credentials/default.json

Credentials
  (active) * Profile (user_oauth) [via active_config]       sk-ant-oat01-EXA...
...

Workspace
  (active) * Workspace                                      wrkspc_01... (Engineering)
```

A profile is the named slot where a sign-in is stored. The teammates compare their outputs to find where their setups differ. The command only reports status, so its exit status is not something to script against.